An IT-asset tracking vendor has stepped back one version and needs a runbook for reconnecting its agents to a ticket tool. The target release of self-hosted Claude Managed Agents supports workload authorization grants (beta), which get each agent an OAuth access token. The runbook order is:

1. Set `agent_identity.wag`.
2. Replace each missing or changed `wag` credential the way access is first given, then confirm that the response keeps the scope or tenant sent.
3. After a restore, repeat deletions made since the backup and stop again any agent access that had been stopped.
4. Only then put back the removed `wag` credential and authorization server hosts.

Step 2 with the `ant` CLI:

```bash
ant beta:vaults:credentials create \
  --vault-id vlt_011CZkZDLs7fYzm3hXhGLUvx \
  --display-name Tickets \
  --beta managed-agents-2026-04-01,self-hosted-2026-12-01 \
  --auth '{type: wag, mcp_server_url: "https://mcp.example.com/tickets", scope: "tickets:read"}'
```

Pass `auth` in `--auth`, because some `ant` releases silently drop `scope` from standard input.